Claude Admin, with the identifier `roles/claude.admin`, is the role that sets up customer-managed encryption keys (CMEK) on Claude Models on Google Cloud (Anthropic managed). CMEK is the optional feature in which Anthropic encrypts certain data at rest with a key the customer creates and controls. For this product, the key is kept in Google Cloud KMS.